**`compaction_control` reacts to tokens, not to task boundaries**

`compaction_control` on `client.beta.messages.tool_runner` (Anthropic Python SDK 0.74.1 or later) starts a compaction, which replaces the history with a summary, based on token usage. It does not wait for a unit of work to end. The Claude Cookbook tutorial of November 24, 2025 processed support tickets in 7 steps each with a 5,000-token threshold: the first compaction came after 2 of the 7 steps of TICKET-3, and the second after 3 of the 7 steps of TICKET-5. This describes SDK-based compaction; Opus 4.6 users are pointed to server-side compaction.